**Q: Subagents or agent teams in Claude Code: which do I pick, and which costs more?**

Pick subagents for quick, focused tasks where you care only about the result. They are the cheaper choice in tokens, because their results are summarized back into the main context. Pick an agent team, which is experimental and off by default, for complex work that calls for discussion: teammates that have to share findings, challenge each other, and coordinate on their own. Teams cost more tokens, since every teammate is a separate Claude instance. A worker that does one job and reports back should be a subagent, while reviewers who need to argue over their conclusions fit a team.